When a developer wants Claude to operate web pages in a browser that their own application launches and runs, the Claude API feature to reach for is the browser use tool. The work is split in two. Claude decides which browser actions to take and emits them as calls, while the application carries out those calls. Because execution happens on the developer's side, browser use belongs to the client-side tools.